**My agent adjusts its `thinking` setting depending on how hard each step looks. Anything to watch for with message threads?**

Yes: `thinking` can't vary inside one thread. Message threads (beta on the Messages API) fix these fields for every request:

- `model`, `tool_choice`, `thinking`
- `context_management`, `output_config`
- top-level `cache_control`
- the set of `anthropic-beta` values
- the `skills` in `container`
- `mcp_servers`, except each server's authorization token

A request that alters any of them fails with a 400 `thread_fingerprint_mismatch`, and the error names the fields that differ. When a step really needs another value, begin a new thread by sending the full conversation in a create request (`"thread": {"type": "create"}`), then continue from that response's `id`.